**Pointing a setting at the right tool from C#**

A C# developer working on a theater's script-formatting agent wants to switch off its text search, but is unsure how a setting says which ability it applies to. In Claude Managed Agents (beta), the built-in toolset has a `configs` array for disabling tools or overriding their settings. Each entry is identified by `name`, whose value is the tool's name, such as `grep` for regex search. An optional `type` field may be added with the identical value:

```json
{
  "type": "agent_toolset_20260401",
  "configs": [
    { "name": "grep", "type": "grep", "enabled": false }
  ]
}
```

Leaving out the inner `type` is equally valid. In the C# SDK, as in the Go SDK, the fields are capitalized: `Configs`, `Name` and `Type`.